A head of operations has watched several internal tools go unused after launch. He wants to know how a homemade tool ever spreads through a team.

The story of CLAFTS, the Gmail tool Jared Sires built with Claude Code to draft customer replies, offers one case, as reported in Anthropic's June 5, 2026 article. Sires shared it in Slack, and within 24 hours others in Anthropic's sales organization had started using it with similar results. John Albert, a BDR on the business development team who regularly worked past midnight emailing customers, helped co-build it. The rest of that team came on board once they saw their teammate getting hours back each day, and from then on they did most of the evangelism themselves.